`anthropic_actor` and `system_actor` are the two Anthropic-side `actor.type` values in the Claude Compliance API Activity Feed. `anthropic_actor` means Anthropic acted on the organization, for example through internal tooling. Its `email_address` is always `null` and exists only for shape consistency with `user_actor`, since Anthropic operators are not represented by individual email. `system_actor` means automated background processing by Anthropic systems, acting without a user or customer credential. Its nullable `service` field names the process when known.